**Q: If I set `max_items = 0` on the plugin marketplaces data source I get nothing back, right? And does `betas` replace what I set on the provider?**

Both beliefs are mistaken. In the Anthropic Terraform provider's `anthropic_beta_plugin_marketplaces` data source, `max_items` is a number giving the maximum count of items to fetch. Setting it to 0 has the same effect as leaving it unset: all items are fetched. To limit the results, give it a positive number:

```hcl
data "anthropic_beta_plugin_marketplaces" "some" {
  max_items = 10
}
```

The `betas` argument is a list of strings sent in the `anthropic-beta` header. Those values go out in addition to the provider's own `betas`, so the provider-level values are still sent.